Sending a request for a model ID unknown to Claude Code began leaving a trace on stderr in print mode with version 2.1.233, released on August 14, 2026. Users who want the message gone can map the ID through `modelOverrides`. The line to look for in the stderr output is marked `[claude-code:unrecognized_model]`.